The Claude Code Migration Kit, a starter kit for large-scale language migrations with Claude Code, applies one doctrine to all six of its steps: "you don't fix the code — you fix the process that produced the code." The doctrine sorts failures into two kinds. Individual failures are burned down by fixer agents. Recurring failures indict a rule, and the response is to amend that rule.